An engineer who applied Claude API cost levers from the top of the report's shortlist downward could end up making a quality tradeoff before a free win such as prompt caching, which reverses the intended sequence. The table is sorted by each lever's savings ceiling and by nothing about timing. `/claude-api cost-optimize` guards against the misreading with a fixed caption on that table: "ranked by savings ceiling, not application order."